**"Format adherence" showed up as an option for my Claude app's eval. Relevant to me or not?**

It depends on whether your app's output is structured. Format adherence is a side-channel metric, one of the measurements an eval runner can record on each case in addition to the output-quality grade. It captures whether the output followed the expected format.

If your Claude app returns structured output, such as JSON records extracted from receipts, the metric applies, and you can pick it if it matters for that flow. If the app writes free-form prose, the condition for this metric isn't met, and other side-channel options such as output length, latency, cost or refusals are the ones to consider.